A wrong compatibility claim in a listing generates returns, so guessing is ruled out when product details are absent. Only two origins are allowed for dimensions, materials, compatibility, certifications and country of origin: data the store already holds on the product, or the owner. If neither supplies a detail, the copy is written around it and the gap is flagged. Claude receives this instruction against inventing product facts from the catalog refresh, the bulk rewrite pass in the `seo-ai-visibility` skill of Anthropic's Small Business plugin.